A wrong, weak or incomplete worker answer still passes the first check that the judge applies in `/math-proof:siege` (math-proof plugin), because the check asks only whether the file honestly attempts its query. What fails is a refusal, an empty or nearly empty file, off-topic text, or work on some other problem; these get the mark DEGENERATE and are disregarded afterwards. The plan brief names this step "Screen first" and applies it from round 2 on.